**MCP Inspector: the Prompts tab**

The MCP Inspector can test a prompt once it has been defined on a Model Context Protocol (MCP) server. Testing takes three steps inside the Inspector: navigate to the Prompts tab, select the prompt, and provide the required parameters. For a prompt named `format` that takes a `doc_id` argument, that means choosing `format` and entering a value such as `outlook.pdf`.